`keep` has two accepted forms on `clear_thinking_20251015`, the thinking block clearing strategy in the Claude API's context editing beta (header `context-management-2025-06-27`). The object `{type: "thinking_turns", value: N}` retains thinking from the last N assistant turns, and N must be greater than 0. The string `"all"` retains every thinking block and maximizes prompt cache hits. Choose between them by what matters more: cache performance or room in the context window.

```python
{"type": "clear_thinking_20251015", "keep": {"type": "thinking_turns", "value": 2}}
{"type": "clear_thinking_20251015", "keep": "all"}
```